**Q: What does a site from WeInc's Instant Website plugin actually look like? And can I pick the colour?**

You can pick the colour. By default, a site made with Instant Website by WeInc, a plugin in the Claude marketplace, gets colours and fonts suited to your kind of business, but it uses the colour you ask for if you name one. The site also includes photos of businesses like yours. Your services, prices and opening hours each appear in their own section. The name of your business and your town go in both the heading and the page title.